Rehearsal changes at an amateur theater should reach the cast through Slack, using the stage manager Alice's account. Alice has approved access, and the developer now holds her token in a Ruby variable with nowhere to put it.

Claude Managed Agents keeps such logins in a vault, a credential store that sessions attach. An OAuth login for an MCP server, here Slack's tool server, is a credential of type `"mcp_oauth"`. The Ruby SDK adds it with the vault ID first:

```ruby
credential = client.beta.vaults.credentials.create(
  vault.id,
  display_name: "Alice's Slack",
  auth: {
    type: "mcp_oauth",
    mcp_server_url: "https://mcp.slack.com/mcp",
    access_token: "xoxp-...",
    expires_at: "2026-04-15T00:00:00Z",
    refresh: {
      token_endpoint: "https://slack.com/api/oauth.v2.access",
      client_id: "1234567890.0987654321",
      scope: "channels:read chat:write",
      refresh_token: "xoxe-1-...",
      token_endpoint_auth: {type: "client_secret_post", client_secret: "abc123..."}
    }
  }
)
```

Only `display_name:` sits beside `auth:`. The server address, token, expiry and `refresh` settings all belong inside the `auth` hash.